**For a TRES ledger link with only a minimum amount and no maximum, do I really keep a trailing comma, like 100, ?**

Yes, the comma stays. The `tres-ledger-link` skill in the TRES Finance plugin for Claude Code defines `amountBetween` with the format `<min>,<max>`. Either side may be empty, but the single comma is required:

```
amountBetween=100,500
amountBetween=100,
amountBetween=,500
```

The first line is a range from 100 to 500, the second means at least 100, and the third means at most 500. The skill pairs this range filter with `amountAsset`, a parameter that takes a single asset ID.